Every quarter, an equity research analyst copies company figures from outside data services into her workbook by hand. She then pastes the same long set of steps from a notes file into her chat to get the analysis done her team's way.

Claude for Excel has a feature for each half of this routine. Connectors pull external context into the workbook, and examples include S&P Global, LSEG, and Daloopa. They address the copying. Skills are reusable task recipes, and they address the notes file: Claude for Excel applies enabled Skills automatically while she works.

The rule for choosing is simple. When the need is information from outside the workbook, a connector fits. When the need is a task done the same way repeatedly, a Skill fits. The add-in supports both and is generally available on Pro, Max, Team, and Enterprise plans.